**I assumed the times on connector requester entries were Unix timestamps, and my integer parsing fails. What format are they?**

They are strings. In the List Connector Request Requesters response of the Claude API, both time fields are RFC 3339 datetime strings such as `"2019-12-27T18:11:19.117Z"`. `created_at` records when the member asked for the connector. `resolved_at` records when the request was decided, and it is null while the request's `status` is `pending`.

Use a datetime parser for both, and check `resolved_at` for null before parsing it or computing how long a member waited. The endpoint is part of the beta Connectors API, which requires `anthropic-beta: ce-connectors-2026-09-16` and serves Claude Enterprise organizations only, except those with HIPAA readiness enabled.